**Fixing back-to-back results later in an async call**

*Long-running job, async tools on the Claude Messages API. Well past the first running result, I ended up with two `tool_result` blocks for one call and no Claude turn between them. I get the 400 `each tool_use must have a single result`. Merge them or delete one?*

That depends on the older block. When it's a progress update, meaning a further running result after the first, merge: send one block containing the output of both, with the `status` of the newer result. A progress update followed by a `"completed"` result becomes one `"completed"` block.

When the older block is a final result, drop the newer one. A call takes no further results once its final result is in.